Requests stop, rather than overflowing onto the subscription, when a Console organization has spent its Claude Max, Ultra, or Team API credits and has no other credits. Nothing is billed to the Claude plan itself, and service returns when the following month's included credits land. A developer who can't wait for that refresh has two options: buy credits or enable auto-reload. Both are done on the Console's Billing page, `platform.claude.com/spending/billing`.